**Q: What's Claude Slides for?**

Claude Slides lets you begin a presentation from a slide template instead of a blank page. Anthropic described it in its September 16, 2026 beta announcement, alongside Claude Design and Claude Docs. You can ask Claude for a deck in any conversation or from the Artifacts tab, then revise it with Claude or edit it directly. The Slides template is in beta on paid plans: it is on by default for Pro, Max, Ultra, and Team, while Enterprise has it off until an Owner enables it.